Some specialist subagents still deserve their own context, yet the main agent should remain in control of the conversation with the user. Wrapping such a subagent as a callable tool that hands back a structured result achieves both, and since nothing in the subagent has to be rewritten, Anthropic's single-agent-loop-kit regards the move as safe to make early. Two kinds of subagent qualify: those marked `as-tool`, and those that were folded into the main agent as a skill and tools but lost the comparison. The kit's skill covers this as step 4, "Keep a subagent, called as a tool".